A sales engineer showed a prototype to one customer under a nondisclosure agreement and assumes that nobody screening the invention needs to hear about it. The ip-legal invention-intake skill in Anthropic's claude-for-legal repository asks about exactly that. Its intake question on public disclosure covers whether the invention was published, sold, offered for sale, demonstrated at a conference, shown to a customer under an NDA, posted to a public repo, written up in a paper, or included in a product release note. If the answer is yes, it asks when and where. Dates matter because, as the skill warns, a one-year US bar runs and foreign rights are lost at first public disclosure. The engineer should report the customer demo with its date and place. A registered patent attorney or agent decides uncertain points.